An escape-room chain already has code that asks Claude to write hint text. Now the operations lead, Marisol, wants a second script that invites new staff to the company's Claude organization and pulls usage figures each month, and she plans to pick from the same list of authentication methods.

That list covers a different job. CLI sign-in, Workload Identity Federation, App Attest, and Developer API keys are the ways code calls Claude, for example to send a message, from accounts and organizations in the Claude Console at `platform.claude.com`. Managing the organization, including inviting members and reading usage, is a separate case handled by Admin API keys and tokens.

Marisol leaves the hint generator on its current credential and looks to Admin API keys and tokens for the new script. She can't fold the two into one Admin API key, because an Admin API key can't call Claude.